Stopping one self-hosted Claude Managed Agents session from reaching the work or memories of another depends on which credential its container holds. A container can authenticate with a token issued for that one session, while the environment key, which the host process uses for polling, stays out of every container. That per-session token approach is used by the `docker-memory/` demo in the self-hosted sandboxes directory of Anthropic's claude-quickstarts repository.